Three Claude Managed Agents endpoints, `/v1/agents`, `/v1/sessions` and `/v1/environments`, carry the same pair of data handling statuses. None of the three is eligible for HIPAA. They are also not eligible for zero data retention (ZDR), with an exception for self-hosted Managed Agents under Legacy ZDR. Managed Agents is in beta on the Claude API and Claude Platform on AWS.

```
/v1/agents
/v1/sessions
/v1/environments
```